A summary of what changed, followed by archiving of the proposals file, is how a playbook review session is meant to finish in Anthropic's Commercial Counsel plugin. Claude is told to take these two steps, in that order, after all the proposals have been resolved. They form the last instruction of the `review-proposals` skill in the `commercial-legal` plugin, found in the anthropics/claude-for-legal repository on GitHub.